The per-request maximum for Agent Skills on the Claude API is 20 Skills. When a role requires more Skills than a single request supports, an enterprise has two options to consider. It can consolidate narrow Skills into broader ones, or it can route requests to different Skill sets based on the type of task.